String matching on "Too many large session transcripts are being read at once" would detect one Compliance API 429 today and could stop working later, because the wording might change. The full text continues: "This is not a limit on your organization. Retry this request after the number of seconds in the retry-after header." A safer test uses the error code. In Python, with `body` holding the parsed JSON error response:

```python
code = body["error"].get("details", {}).get("error_code")
server_busy = code == "transcript_read_server_busy"
```

The code being checked is `transcript_read_server_busy`, which only the local session messages endpoint returns.